**Options of `sra_geo_fetch.py download`**

`sra_geo_fetch.py download`, the command that fetches a GEO study's FASTQ files in the nextflow-development skill of Anthropic's bio-research plugin, accepts five options. `-o/--output` sets the output directory and is required. `-i/--interactive` lets the user choose a sample group interactively. `-s/--subset` filters by data type, for example "RNA-Seq:PAIRED". `-p/--parallel` sets the number of parallel downloads and defaults to 4. `-t/--timeout` sets the download timeout in seconds and defaults to 600.

```bash
python scripts/sra_geo_fetch.py download GSE110004 -o ./fastq \
    --subset "RNA-Seq:PAIRED" --parallel 6
```